# How to set up Claude for a business development team: John Albert's starting steps

John Albert, a business development rep (BDR) at Anthropic, published advice on August 7, 2026 for teams adopting Claude. BDRs qualify inbound demand and build outbound pipeline at the start of the sales process. The steps below arrange four of his recommendations as a setup sequence.

**1. Write the knowledge base first.** Albert says to build it before any workflow. Gather the questions the team answers again and again, pair each with the team's best answer, and keep them in a single external-facing document. Nobody has to type it out by hand: a team can point Claude at its relevant product docs and team channels and have it produce the first version.

**2. Show Claude how the team works.** His reasoning is that Claude drafts against the context it is given. For outbound work, meaning outreach that the team starts, useful material can include messages that worked and the ideal customer profile (ICP), the team's description of the accounts that fit best.

**3. Teach Claude each rep's voice.** Every rep can have Claude learn their writing style, so that a draft arrives sounding like the person who will send it. At Anthropic, each rep creates this style profile with a voice skill that reads documents, messages and emails they have written.

**4. Leave sending to a person.** Albert's rule is "Keep a person on every send." On his team Claude generates the drafts, and the reps still read, edit and send them.